`binaries` is the part of an NVIDIA OpenShell network policy rule that lists the programs allowed to use the rule's endpoints, and it extends to child processes. A process missing from the list can still use those endpoints if any of its ancestors is listed. Anthropic's claude-quickstarts openshell-policy project saw this on OpenShell 0.0.116 and on 0.1.2, and it classes the behavior as not an issue. For whoever writes a rule, the consequence is that listing a shell or an interpreter covers everything it starts.